Bounce rate for content marketing, in the performance-report skill of Anthropic's knowledge-work-plugins marketing plugin, is single-page sessions / total sessions and shows content-audience fit and user experience (UX). Content ROI is revenue attributed / content production cost. The skill's content table also covers pageviews, unique visitors, average time on page, scroll depth, social shares, backlinks earned, and lead generation, meaning leads attributed to content.